# Decision guide: will a Claude API workload run on Claude Platform on AWS?

Claude Platform on AWS gives access to the Claude API through an AWS account while Anthropic runs the stack. The starting assumption for any workload is parity with the first-party API, apart from the platform's listed feature limitations, which deserve a check before committing. Find the need below and read across.

| If the workload needs | Use |
| --- | --- |
| Office or PDF documents | The pre-built PowerPoint, Excel, Word and PDF Agent Skills, which work with no additional setup |
| A team's own Skills | Custom Agent Skills, passed in the same `container.skills` parameter as on the Claude API |
| Code to be run | The code execution tool, in Anthropic's managed sandbox |
| Tools | Any tool use capability, since all are available |
| Real-time output | SSE streaming |
| High throughput | Batch processing |
| Lower latency and cost on repeated content | Prompt caching of tools, system prompts and message history, with a 5-minute TTL, a 1-hour TTL or automatic caching |
| Files reused across requests | The Files API |
| Control over thinking | Adaptive thinking, the effort parameter, and extended thinking on models that support it, all with Claude API parameters |

**If it depends on a beta feature,** send the standard `anthropic-beta` header. Anthropic operates both platforms, so most new features and beta headers arrive without a separate integration step.

**If it depends on the newest models,** expect them typically on the same day as the first-party launch.

**If it depends on long prompts or long-term planning,** the first-party numbers carry over. Context windows are the same size per model, and deprecations and retirements follow the first-party schedule.